**Signed out and moved to another organization after a transfer**

Dana, a budget officer, was reassigned from one bureau to another. She found herself signed out of Claude for Government, and she now belonged to a different organization, with her earlier role and seat tier reset. She asked the help desk whether her account had broken.

This matches how directory sync (SCIM), the feature that syncs an agency's directory with Claude for Government, was changed in release 2026.10.21.2. From that release, existing members could move to their provisioning rule's organization without signing in first. The move signed the member out and reset both role and seat tier.

For the help desk, the check is to see which organization Dana's provisioning rule names, then review her role and seat tier there, since the move reset both of them.